**Q: My understanding is that Lacuna Research can give an overview of a whole ML subfield, hypotheses included. True?**

True. The Claude marketplace listing for the Lacuna Research connector says that Claude can use it to map a research area. The map has three parts: the main lines of work in the area, its leading authors, and generated research hypotheses. The listing's word for those hypotheses is "generated," which is worth keeping in mind when you read them. This area-level view sits alongside the connector's paper-level features, such as lookup and full-text reading, and it draws on Lacuna's knowledge graph of machine learning and AI research.